At Friday's review, the maintainer of a podcast show-notes generator on Claude Opus 5.5 plans to present a single before-and-after score. The fix stopped the app from rewriting earlier turns, which had been costing it reasoning: with preserved thinking on the Claude API, an edit to an earlier turn invalidates every thinking block after it.

One score is too little for the three-arm protocol, the A/B/C eval experiment that validates such a migration. Its report sets three things side by side for each traffic class, such as short clips and full episodes:

- the scores of Arm 1 (today's harness), Arm 2 (the same harness with `drop_block`, which discards invalid thinking instead of failing the request) and Arm 3 (the fixed harness with `drop_block`)
- the token usage
- the two drop counts, from the two `drop_block` runs

`drop_block` is set in the eval runner's configuration for this experiment, never in production code.